Workflows, subagents and an advisor are each switched on or off separately for an agent in the Claude Managed Agents beta. The switch is an object whose `type` is `enabled` or `disabled`, placed under `workflows`, `subagents` or `advisor`; any of the three may be omitted. They sit in an object of type `multiagent_20261001`, although agents that already exist may show the earlier type `coordinator`. The CreateAgent field that takes this object is `multiagent`.

```json
{
  "type": "multiagent_20261001",
  "workflows": { "type": "disabled" },
  "subagents": { "type": "enabled" },
  "advisor": { "type": "disabled" }
}
```